Priya maintains a small open-source mapping library. She wants an assistant that answers when volunteers call on it in issue threads, and she also wants a workflow that hands the assistant a fixed task with nobody asking. She wonders whether that takes two separate tools.

One tool covers both. Claude Code Action, from the GitHub repository anthropics/claude-code-action, is a GitHub Action with two modes. In tag mode, Claude responds to `@claude` mentions on issues and PRs. In agent mode, Claude runs a task supplied through the `prompt` input.

Priya doesn't set the mode herself, because it is auto-detected. The function `detectMode()` in `src/modes/detector.ts` picks the name "tag" or "agent". If `prompt` is provided, the run is agent mode. If a comment or issue event containing `@claude` triggers the run, it is tag mode.